Deleting a user's call history in Zoom Phone has no scope of its own apart from the one for deleting a user's call log. The partner-built Zoom plugin for Claude, in its table of granular OAuth scopes per Zoom API endpoint, shows Delete a user's call history and Delete a user's call log with an identical set of three scopes:

```
phone:delete:call_log
phone:delete:call_log:admin
phone:delete:call_log:master
```